The check-catalog skill, part of the Claude marketplace plugin Store Manager for Horoshop by MakeBox, audits a Horoshop (Хорошоп) catalog without changing it. According to the plugin's listing, it looks for problems such as products without photos, description or SEO, wrong old prices and discounts, zero prices, and sold-out products that are still shown in the store.